"How far above our minimum score does a cheaper setup have to land before we trust it?" The developer of an insurance-claim routing service cannot answer, because nobody has checked how much the eval score moves when nothing changes. That amount is the noise bar, and it should be measured before the cost walk begins, meaning before stepping through Claude model × effort combinations (cells) in search of a cheaper one.

There are two ways to get it. The developer can run the incumbent configuration, the current best setup, several times and look at the spread. Alternatively, they can compute pass@k over results files that already exist. With the noise bar in hand, both the margin over the quality floor and the rule for promoting a cell to incumbent have a concrete number to work with.